Hannah freelances for small restaurants and has a dozen booking functions she wants Claude to call. She typed out the argument definitions for the first two by hand, lost an hour to mismatched braces, and is dreading the other ten.

Claude can write these tool schemas for her. A tool schema is the JSON definition that tells Claude what a function expects and how to use it, and there is no need to write one from scratch. The process runs as follows:

1. Copy the tool function.
2. Go to Claude and ask it to write a JSON schema for tool calling.
3. Include Anthropic's documentation on tool use as context.
4. Let Claude generate a properly formatted schema that follows best practices.

After Claude produces the schema, Hannah copies it into her code file. She then repeats the steps for each remaining booking function.